Amara builds web shops as a freelancer. She likes that the Claude Code CLI, when connected to VS Code, picks up her highlighted code and the path of the active file with each prompt. One file is different: she often has `.env` open to edit API keys and doesn't want highlighted text from it to travel with a prompt.

Turning off the **Attach Selection** and **Attach Open File** settings would limit the context for every file, which is more than she wants. The targeted choice is a `Read` deny rule, a Claude Code permission rule, for the path of the sensitive file. Claude Code applies the rule to the selected text and to the notice about the open file.

This comes with a caveat. Claude Code applies the rule to that editor context on a best-effort basis, so Amara shouldn't treat the exclusion as a guarantee.